Mateo, an identity engineer at a university, is creating the app registration that lets researchers sign in to Claude Desktop through their web browser. The form asks where the provider should send users after they authenticate, and a desktop app has no website to point at.

Claude Desktop on third-party (3P) receives that redirect on a loopback address, meaning the user's own computer. When `inferenceIdpAuthFlow` (since version 2.7032.0) is `browser`, which is the default, the redirect URI to register with the identity provider has this form, with `<port>` replaced by the port number:

```
http://127.0.0.1:<port>/callback
```

Microsoft Entra is the exception, because it accepts any loopback port. If the university uses Entra, Mateo registers the URI with no port:

```
http://127.0.0.1/callback
```